**Q: My roadmap gets reshuffled every time someone forwards a customer email, and the team is dizzy. Any guidance from Anthropic's product-management plugin?**

The plugin's roadmap-update skill calls this problem "roadmap whiplash" and offers two rules that apply to your case. First, do not change the roadmap for every piece of new information; have a threshold that new information must cross before it justifies a change. Second, batch roadmap updates at natural cadences, such as monthly or quarterly. The skill allows an exception to batching when something is truly urgent. Under those rules, a forwarded email that falls below your threshold would not alter the roadmap, and non-urgent changes would wait for the next monthly or quarterly update.